A retired engineer named Tomasz has worked through online lessons before and found that reading alone left him stuck. He wants help laying out a first project, answers that someone has checked, and a real person to turn to. The AI School by MakeBox plugin in the Claude marketplace covers all three alongside its lessons. Its listing names project scaffolding, reviewed answers and requests to a human teacher. Two of these have their own components. The one called project-starter helps a learner begin an AI project with a Markdown project structure and copyable prompts, and the one called mentor-requests prepares, opens, follows up and closes the learner's requests to the AI School by MakeBox teacher. Tomasz can therefore study, build and ask questions through the same plugin.